Two veterinarians hired a contractor to build a front-desk assistant in which Claude checks open appointment slots and books one. The contractor's first draft is mostly plumbing: spotting when Claude wants a function called, running it, packaging the output, sending it back and retrying.

Claude's SDK already does this work through the tool runner. It executes tools automatically and manages the `tool_use` loop (the cycle that repeats while a response's `stop_reason` is `tool_use`), the formatting of results, and retries, in much less code than a manual version. For most use cases it is the better choice over handling tool calls by hand, so the contractor can hand the draft's plumbing to it.

One exception matters: the tool runner does not support async tools, whose calls can still be running when a response ends. If the clinic adds one, it needs a loop written for async tools.